After instant compaction in the Claude Cookbook's Python recipe, the conversation opens with one user message: "This session is being continued from a previous conversation. Here is the session memory: ... Continue from where we left off." Turns the summary does not yet cover, sliced from `last_summarized_index` onward, follow it unchanged. The index is then reset to 1, the position just past the summary message. Holding a `threading.Lock` throughout, the `compact()` method of `InstantCompactingChatSession` performs this replacement.

```python
with self._lock:
    unsummarized = self.messages[self.last_summarized_index :]
    ...  # build summary_message, a list with the one user message
    self.messages = summary_message + unsummarized
    self.last_summarized_index = 1
```